**`503` on credential and domain entry requests**

`503`, when returned for a request to change a Claude Tag Bundle's credentials or domain entries, means the Activity Feed may overstate what happened. The request can record events even if nothing was stored. To see the real state, read the Bundle's credential list or its domain entries. This applies to the Claude Tag API, which is in beta and open to Claude Enterprise organizations only.